Claude Cowork tasks with many steps use more of your usage than quick questions, since each step Claude takes uses tokens. Three measures help if you hit usage limits quickly. Group related work into one task instead of several. Start a new conversation for unrelated work, so Claude isn't carrying extra context. Check your usage in Settings > Usage. Cowork is available on paid Claude plans.